Advanced questions about organizing a Claude Code plugin include how components move through discovery and activation, how to arrange commands, agents, skills, hooks and scripts, which patterns span several components, and which practices help with scalability. Within the plugin-structure skill of the plugin-dev toolkit, these questions are handled by the reference file called component-patterns.md.